To steer how Claude Fable 5.2 begins or formats a reply, state the requirement in the system prompt. Code written for Claude Opus 4.5 or an earlier Opus model may do this by writing the first words of the assistant turn itself, a technique called prefill, and those prefills must go. On the receiving side, any custom handling of a tool call's input should give way to a standard JSON parser.